**Reviewer can read Safety Case files but not older versions. What's missing?**

*Enterprise Frontier Safeguards, our own S3 bucket.*

Basic read access doesn't cover earlier versions. In a customer-owned Amazon S3 bucket for Enterprise Frontier Safeguards (EFS, in beta), add two more actions to the reviewer's IAM policy: `s3:GetObjectVersion` and `s3:ListBucketVersions`.

Apply the limits you already use for reading Transcripts and Safety Cases. That means `transcripts/` plus the review prefixes, which are `review-cases/`, `review-responses/`, `review-summaries/`, and `review-notices/`. These two actions come on top of the read permissions (`s3:GetObject`, prefix-limited `s3:ListBucket`, and `kms:Decrypt` on the key) and don't replace them.